**claude-desktop-buddy character folder is too big. How to shrink the GIFs?**

A character pack for claude-desktop-buddy, the folder with `manifest.json` and the 96px-wide GIFs for a custom pet, must fit under 1.8MB as a whole. The repository's README suggests compressing the GIFs with gifsicle, using these options:

```bash
gifsicle --lossy=80 -O3 --colors 64
```

According to the README of anthropics/claude-desktop-buddy, this typically cuts GIF size by 40–60%. That range is a typical result, so check the folder's total size against the 1.8MB limit afterward.